Position decides whether an option reaches the sessions that Claude Code's Remote Control server starts: anything meant for them goes after the `remote-control` verb. If Claude Code refuses to start and says that a flag such as `--settings` is not carried over to those sessions, delete it from before the verb and use Remote Control's own option instead, for example `claude remote-control --settings <file>`. To see which options are accepted after the verb, run:

```text
claude remote-control --help
```